**What the async tools beta changed for Claude Managed Agents**

The async tools beta for Claude Managed Agents, launched on December 9, 2026, let an agent stay active during its own tool calls. While a call was still running, the agent could continue its work and could also respond to messages that you sent. Sessions got the behavior when created with `async_tools` set to `{"type": "enabled"}`. The feature affects your side of the integration too, because it changes how your client answers tool calls.